The `web_fetch` tool reports `url_not_in_prior_context` when it declines a URL in self-hosted Claude Managed Agents. It fetches only URLs that come from certain sources, and the fix is for your client to put the URL in a user message. Should the fetch fail even then, see whether the page redirects to another site. In that case, send the final URL.